**I'm building an activity log for Claude's code execution tool. How can I tell when it reads, writes, or changes a file through its editor?**

Look for `server_tool_use` blocks whose `name` is `text_editor_code_execution`, then read `input.command`. The value `view` comes with a `path`; `create` comes with `path` and `file_text`; and `str_replace` comes with `path`, `old_str`, and `new_str`. An edit looks like this:

```json
{
  "type": "server_tool_use",
  "id": "srvtoolu_01E6F7G8H9I0J1K2L3M4N5O6",
  "name": "text_editor_code_execution",
  "input": {
    "command": "str_replace",
    "path": "config.json",
    "old_str": "\"debug\": true",
    "new_str": "\"debug\": false"
  }
}
```

The outcome follows in a `text_editor_code_execution_tool_result` block, and its `tool_use_id` equals the call's `id`, which lets your log pair them.